A chart of agent usage per employee at a moving company has one large unlabeled bar. The developer traces it to report rows where both the key and the account are empty, all from the route-planning agent that the backend launches with a shared key.

Those rows are correct. When a Claude Managed Agents (beta) session is started with a workspace key or by a deployment, the usage report of the legacy Usage and Cost API shows `null` for `api_key_id` and for `account_id`. The usage is reported under an Anthropic-managed service account, one of which Anthropic creates in each workspace where sessions run.

Grouping the report by `service_account_id` reveals that account's ID, which has the form `svac_...`. The chart can give it a bar of its own beside the per-member bars built from `account_id`.